A researcher named Sofia notices that Claude can't fetch from a site she needs during a Claude Code cloud session. She opens her lab's common setup to loosen the restriction, and nothing in the dialog can be edited.

The control she is after is the **Network access** selector, which sets the outbound connections an environment's sessions can make. For an environment of her own, she opens it for editing and picks a level in that selector.

Her lab's setup is different because it's a shared environment, which an Owner provides to every member on a Team or Enterprise plan. Shared environments open read-only there, even for Owners. To alter one's network access, an Owner goes to the **Cloud environments** page in admin settings at https://claude.ai/admin-settings. Sofia should send her request, with the site she needs, to an Owner.